**How Claude's GitLab API requests get their token**

Each API request that Claude Tag sends to an organization's GitLab host carries the token that an admin saved in the GitLab connector. That token is attached outside the sandbox, as the request reaches the network boundary, and this happens for every such API request. The component responsible for injecting it is called Agent Proxy.